**In MCP code mode, what should my host do when the model's script crashes halfway, after some tickets were already created?**

Return the error to the model. In MCP programmatic tool calling (code mode), where the model writes a script that calls tools from a sandbox, an uncaught error that terminates the script should be surfaced by the host as the script's result. The model then has the chance to self-correct.

The tickets filed before the crash are partial side effects that were already committed, and the model is responsible for reporting them. Tool errors reach the script as exceptions when the generated wrappers convert `isError: true` responses into thrown errors.